**Q: I'm not sure whether our cluster has the v1alpha1 or v1beta1 Agent Sandbox API. Can cma-dispatcher work it out?**

Yes, with `auto`. In `cma-dispatcher`, the Kubernetes dispatcher for Claude Managed Agents, the `-api-version` flag (variable `CMA_DISPATCHER_API_VERSION`) selects the `agents.x-k8s.io` version. It accepts `v1beta1`, which is the default, `v1alpha1`, or `auto`, which asks the cluster at start. `auto` needs `-claim-mode` to be set as well:

```sh
CMA_DISPATCHER_API_VERSION=auto
CMA_DISPATCHER_CLAIM_MODE=direct
```

The claim mode decides how a session gets its Sandbox: `sandbox_claim` goes through a SandboxClaim on the warm pool, and `direct` creates the Sandbox with no claim. Keep in mind that `sandbox_claim` is refused under `v1alpha1`.